**One check before using a "please continue" loop**

Concatenating partial replies across follow-up requests depends on each truncated Claude Messages API response actually containing its unfinished text. Under one beta feature that assumption fails, because `content` omits the incomplete block and text can disappear from the assembled answer. The feature is Resumable Messages. Before reaching for a continuation prompt, a developer checks whether the request enables it, and if so uses its resume-a-turn steps in place of concatenation.